**Q: If we let users export from Claude Desktop, what ends up in the export? I assumed credentials are always stripped out.**

They aren't always. Claude Desktop v4.23118.0 (2026-11-05) extended the managed key `claudeAiImport` so that, with `exportEnabled`, an export also held:

- attached files
- projects and their files
- memory
- scheduled tasks
- saved skills
- uploaded plugins
- some app preferences
- local MCP servers

Any passwords or API keys inside those items are included. An API key pasted into a project file or a saved skill, for example, travels with the export. What's left out is narrower: sign-ins and the variable values of the local MCP servers are not exported.